**Add compute: connecting a machine with remote control**

**Add compute**, found under **Remote compute** at claude.ai/science, starts a remote control connection between a machine and Claude Science. Select it and copy the command it shows. Run that command in a terminal on the machine you're connecting, sign in with the same Claude account and organization, and answer yes to the questions. On a Mac, answer no to the GPU question unless you need the GPU. Back in the **Add compute** window, pick the machine and select **Start new chat**.